An artwork's palette does not have to match Anthropic's brand colors, even though the viewer around it does carry Anthropic branding. The interface of the HTML artifact keeps the branded styling, and the colors on the canvas fall outside that obligation. This distinction between UI styling and art colors comes from the requirements list of algorithmic-art, the skill in Anthropic's anthropics/skills repository that directs Claude in making p5.js generative art.